To place a planned research project within its field, a literature search can move through five angles: a broad overview of the field, a specific look at the exact approach, a sideways look at related systems or methods, benchmarks for the current state of the art, and the identity of others doing the same work. This is the search strategy that Skill 9, the Meta-Framework of the scientific-problem-selection skill in Anthropic's bio-research plugin (knowledge-work-plugins repository), recommends for PubMed use throughout its workflow.